`EnvironmentWorker`, imported from `anthropic.lib.environments` in the Python SDK, runs self-hosted Claude Managed Agents sessions and accepts memory store options (beta). This worker syncs at most every 10 seconds and merely logs deletions. Create `/workspace` before starting it. `SIGINT` and `SIGTERM` cancel the task.

```python
import asyncio
import contextlib
import os
import signal
from anthropic import AsyncAnthropic
from anthropic.lib.environments import EnvironmentWorker


async def main() -> None:
    environment_key = os.environ["ANTHROPIC_ENVIRONMENT_KEY"]
    environment_id = os.environ["ANTHROPIC_ENVIRONMENT_ID"]
    async with AsyncAnthropic(auth_token=environment_key) as client:
        worker = EnvironmentWorker(
            client,
            environment_id=environment_id,
            environment_key=environment_key,
            workdir="/workspace",
            memory_sync_interval=10,  # seconds
            memory_sync_deletions="log_only",
        )
        task = asyncio.create_task(worker.run())
        loop = asyncio.get_running_loop()
        for signum in (signal.SIGINT, signal.SIGTERM):
            loop.add_signal_handler(signum, task.cancel)
        with contextlib.suppress(asyncio.CancelledError):
            await task


asyncio.run(main())
```